Forty thousand customer reviews sit in a hotel chain's database, and the developer has been asked to label each one by topic before the quarterly meeting. Her first script sends one review to Claude, waits for the answer, then sends the next, and it has to be watched the whole time.

Batch processing on Claude Platform, through Message Batches, fits this job. A batch takes many Messages API requests and runs them asynchronously, so her script submits the work and reads the output after the batch has ended. One result comes back for every request, and the `custom_id` on each result tells her which review it belongs to.

She should plan for one detail: a request declined by a safety classifier still returns as `succeeded`, with the stop reason `refusal`, and batches have no server-side fallback to another model.